**Am I right that in the Data Analyst plugin from Anthropic's knowledge-work-plugins repository, some of the included data warehouse servers aren't actually set up yet?**

Yes. The data warehouse category, written `~~data warehouse` in the plugin's files, lists four included MCP servers: Snowflake, Databricks, BigQuery and Definite. Three of them, Snowflake, Databricks and Definite, carry an asterisk in the plugin's CONNECTORS.md, and the note attached to it reads "Placeholder — MCP URL not yet configured". BigQuery is the only one of the four without that mark. Don't take a warehouse's presence among the included servers to mean that its URL is filled in. Beyond those four, the plugin names Redshift, PostgreSQL and MySQL as other options for the category.